**Why did Citi pick Claude?**

Citi gave three reasons in a statement on Anthropic's Claude for financial services page, where it said it chose Claude as part of its AI-powered Developer Platform. The first was capability: Claude's advanced planning and agentic coding. The second was Claude's focus on safety and reliability. The third was practical fit, namely compatibility with Citi's workloads. The statement describes Claude as one part of the Developer Platform, and the reasons are Citi's own account of its decision.